**Q: I'm new to the beta Agents part of the Claude API. If I have an agent's ID, which call shows me its versions? I assumed it would be a POST with the ID in the body.**

It is a GET request, and the ID goes in the URL path. The Claude API reference documents this in its beta Agents section under the name List Agent Versions:

```
GET /v1/agents/{agent_id}/versions
```

The part in braces, `{agent_id}`, is a placeholder. Replace it with the identifier of the agent you are interested in, and the endpoint lists the versions of that agent. The path begins with `/v1/agents/`, continues with the agent's ID, and ends in `/versions`. Note that the endpoint is filed under the beta portion of the API reference.